Halfway through a quarter, a biotech lab reassigned its "Assay notes" project from cost center `Discovery` to `Preclinical`. Its spend loader uses the project ID as a unique key and now fails, because that one ID arrives twice with different cost centers.

The Usage and Cost Analytics API is behaving as designed. In reports by project and project tag (beta, header `analytics-usage-cost-2026-08-24`), a project shows up in several rows with the same ID and different tag values when its tag value was set, changed, or removed during the range. Each value that has usage or cost gets its own row. Usage from a time when the project had no value for the tag appears in a row with the project ID and no tag value.

The loader should key rows on the project ID together with the tag value.